The agent that repairs broken links and layout bugs on a public library's website was given a stronger model to consult, yet a week of transcripts shows it almost always working alone. Nothing is misconfigured.

The feature involved is the advisor tool on Claude Platform, a beta (header `advisor-tool-2026-03-01`) added to a Messages API request as type `advisor_20260301`. A faster executor model does the task and can ask a higher-intelligence advisor model, such as `claude-opus-5-6`, for a plan. When the system prompt says nothing about timing, the executor tends to under-call the advisor in some domains, and coding tasks are the leading case.

The remedy is steering in the executor's system prompt, with sentences like this one from Anthropic's suggested coding prompt:

```text
On tasks longer than a few steps, call advisor at least once before committing to an approach and once before declaring done.
```

A prompt doesn't guarantee a call, so the developer should measure the call rate afterward.